Each article in an IT helpdesk's knowledge base carries a small "drafted by" footer. The developer fills it from the model name in the outgoing request, `claude-fable-5`, and later learns that some drafts came from a different model after a refusal.

The request is the wrong place to look when server-side fallback is on (beta, header `server-side-fallback-2026-07-01`). The Claude API reports the author of the returned message in the response's top-level `model` field. If `claude-fable-5` declines and `claude-opus-4-8` answers, the relevant fields read:

```json
{
  "model": "claude-opus-4-8",
  "stop_reason": "end_turn",
  "stop_details": null
}
```

The turn ends normally, so `stop_reason` and `stop_details` give no hint of the earlier refusal. The footer should use the response's `model`. On a stream refused partway through, read the last `fallback` block's `to.model` instead, because `message_start` names the requested model.